A QA tester for an appliance maker notices that real customers often forget their vacuum's serial number at first, or type one that isn't on file. He wonders whether the test set for the troubleshooting agent covers either case. The as-tool plan for the support-desk example in Anthropic's single-agent-loop-kit (audit date 2026-10-09) found both missing from its eval and described a task for each. The first gap was a multi-turn diagnostics task. Turn 1 would be t16's message and turn 2 "It's SN-VAC-3391.", graded on error code E42 and the brush-roll fix; it is a heavy task. The second gap was a tool error from a serial number that does not exist: "My vacuum SN-VAC-0000 keeps stopping", graded on saying the device was not found, leaving out E42, and making no writes. That one is a light task.